**Buffer plugin for Claude: can it tell me which posts did well?**

It can. With Buffer, the social media scheduling and analytics tool, connected through its Claude Marketplace plugin, you can ask Claude to check what's performing. The listing names three measures: reactions, comments and reach. You can view them in two ways. One is the wide view, across channels and date ranges, such as asking about reach on all your channels last month. The other is post by post, for when you want the reactions and comments on individual posts.